**Deciding what a script can check automatically**

Tomás maintains a prompt that has Claude produce configuration snippets through the Claude API. He has a list of complaints from users and wants to know which ones a plain program could catch without asking another model for an opinion.

In code-based grading, the code grader, which is ordinary code that inspects Claude's output, handles two criteria:

- **Format:** the response returns only the requested code type (Python, JSON or Regex), without explanations.
- **Valid Syntax:** the generated code actually parses correctly as the intended language.

A complaint such as "it added a sentence before the JSON" falls under Format, and "the JSON was missing a closing brace" falls under Valid Syntax. Both belong to the code grader. A complaint such as "it configured the wrong thing" concerns Task Following, a third criterion that the model grader evaluates instead.